A physics student working through problem sets with Claude on Claude.ai wants to see how each solution is reached, to be told when his setup is mistaken, and to know which steps are shaky. He isn't sure how to ask.

Plain, explicit instructions at the start of the chat are the approach that Anthropic's AI Fluency Index report (February 2026) recommends, under the name setting the terms of the collaboration. It suggests wording such as:

```text
Push back if my assumptions are wrong.
Walk me through your reasoning before giving me the answer.
Tell me what you're uncertain about.
```

The first line matches his wish to have a mistaken setup challenged, the second puts the steps ahead of the result, and the third asks for the doubtful parts. According to the report, establishing such expectations up front can change the dynamic of the rest of the conversation.